Spending caps worked on every session of a nonprofit's grant-writing assistant until the team moved to a model ID of its own choosing, `acme-sonnet`. Now the self-hosted Claude Managed Agents server won't let those sessions have a budget.

The server computes a session's cost from model prices, and a session can't be given a budget if any of its models has no price. One unpriced model is enough to block it. An ID that was added or mapped needs its own price when it doesn't start with a known model's ID, which is the case here. The price goes under `pricing.models` in the settings file, in US dollars per million tokens, with each value in quotes:

```yaml
pricing:
  models:
    acme-sonnet:
      input: "3"
      output: "15"
```

`pricing.models` has no environment variable, and the servers read the new price after a restart.